**Estimating input size on a model with no published overhead**

A theatre's stage-management assistant has eight functions for cues, props and call times, and it runs on Claude Fable 5.1. The developer wants to know how many input tokens a typical request will use before opening night. He looks for the size of the system prompt that the Claude API automatically adds when tools are present, and finds figures for Opus, Sonnet and Haiku models but none for his. His stopgap is to borrow the 285 tokens listed for Claude Opus 5.6.

Token counting replaces the borrowed number. It estimates a request's input tokens with the request's tools included, and it also works for models that have no listed tool use system prompt count. He counts a representative request with all eight functions, then multiplies by Claude Fable 5.1's base input price of $10 per million tokens.